**CLAUDE.md scopes in Claude Code**

`CLAUDE.md` files hold information that Claude Code reads automatically, and you can have several of them, each for a different scope:

- **Project**: checked into git and shared between engineers.
- **Local**: not checked into git, and meant for your own particular notes to Claude.
- **User**: used across all of your projects.

The scopes differ in whether the file is shared through git and in how widely it applies.